**I'm the project manager assigning tasks for our Claude Enterprise MCP tunnel launch. Can it all go to the platform engineer?**

Split it three ways. The engineer handles the cluster side and reads the Kubernetes logs: the `tunnel-client` log for the connection and the `mcp-proxy` log for the test result. An Owner (the Owner or Primary Owner role) adds the custom connector in claude.ai under **Organization settings > Connectors**. A member of the organization does the live test: they find the connector in their connector settings, click **Connect** to sign in, and ask Claude to use one of the connector's tools.

Schedule the member and the engineer together, because the engineer runs the proxy log command within 2 minutes of the member's call.